**Prompt review: asking Claude to split a workflow into steps**

A scientist taking Claude Academy's AI Fluency for Scientists (beta) submitted this prompt for the workflow exercise:

```text
Break my weekly analysis into steps.
```

**Comment 1: your own list comes first.** In this exercise you write the steps of a repeated workflow alone, then have Claude break down the same workflow, answer its questions and compare the two lists.

**Comment 2: the prompt leaves a lot unsaid.** It invites no questions, sets no level of detail and asks for no way to check a step. The course suggests this wording:

```text
Here is a workflow I repeat: [your workflow]

Ask me up to five questions about how I do it. Then break it down into steps. Be extremely specific and granular in your steps. Answer in a table: the step, its inputs, its process, its outputs, and how I would check that the step went right.
```

**Comment 3: the columns match the troubleshooting method.** When an AI fails at a job, the course recommends dividing the job into steps to locate the problem. For every step you name the inputs, the process, the outputs and the check, and you then work on one step at a time. The requested table records those same four things.

**Comment 4: the draft has no save step.** Once the table is right, send this follow-up in the same chat:

```text
Save the table in my folder as a file called "workflow steps."
```